Switching to `between_tools` on Claude Sonnet 5.5 calls for a prompt cleanup. This thinking type, sent as `thinking: {"type": "between_tools"}`, runs the model without up-front thinking, and any instruction telling the model not to think should be taken out when it's in use. Leaving such wording in place makes the model more likely to write internal XML tags into the output that users see.